Dmitri administers an outbound gateway that forwards only the request headers on an approved list. A development team wants to fetch its list of uploaded files from the Claude API through the gateway, and he needs to know which Anthropic-specific headers to let through besides the credentials.

The Claude API's List Files endpoint, `GET /v1/files`, accepts two optional string headers: `anthropic-version` and `anthropic-workspace-id`. A direct call to `api.anthropic.com` can send the version header alongside a bearer token:

```bash
curl https://api.anthropic.com/v1/files \
    -H 'anthropic-version: 2026-10-21' \
    -H "Authorization: Bearer $ANTHROPIC_API_KEY"
```

The second header shows up in the request for Claude Platform on AWS, which sends `anthropic-workspace-id: $ANTHROPIC_AWS_WORKSPACE_ID`. Dmitri adds both names to the approved list. Paging and filtering need no headers, because `limit`, `page` and `ids[]` are query parameters.